A helpdesk ticket router in Python calls Claude through Google's Vertex AI with `AnthropicVertex`. The team wants the Claude API's request format while staying in a Google Cloud project, and needs an ordered list of changes.

The destination is Claude Models on Google Cloud (Anthropic managed), which Anthropic operates. The move runs as follows:

1. Do the first-time setup: a Marketplace subscription, two services to enable, and an Anthropic organization.
2. Grant `roles/claude.user` to the calling identity.
3. Replace the client with `AnthropicGoogleCloud` (in beta).
4. Set the project and workspace ID.
5. In older model IDs, replace the `@` before the date with a hyphen.

```bash
pip install -U "anthropic[google_cloud]"
```

```python
from anthropic import AnthropicGoogleCloud

client = AnthropicGoogleCloud(project="ticket-router", workspace_id="wrkspc_...")
```

The location stays `global`, so the team checks data-location needs before starting.